A recipe-planning app shows a spinner labelled "queued" until its agent starts working, and for some jobs the label never changes even though the work proceeds. The client is watching for the session to move from `idle` to `running`.

In Claude Managed Agents, that transition does not occur when a session is created with a non-empty `initial_events` array, the list of events sent at creation time. The agent loop starts in the same call, and the session is created directly in `running` without ever passing through `idle`. A client waiting for `idle -> running` waits forever. The fix is to read `status` from the create response, shown here with the Python SDK:

```python
session = client.beta.sessions.create(
    agent=AGENT_ID,
    environment_id=ENVIRONMENT_ID,
    initial_events=[
        {"type": "user.message", "content": [{"type": "text", "text": "Plan five dinners."}]},
    ],
)
started = session.status == "running"
```